**`window.zoomCampaignSdk.native` handlers**

`exitHandler` and `commonHandler` are the two handlers under `window.zoomCampaignSdk.native` that make up the native bridge contract in Zoom's Virtual Agent samples for Android and iOS. The native bridge connects JavaScript with the mobile app's native code.

```
window.zoomCampaignSdk.native.exitHandler
window.zoomCampaignSdk.native.commonHandler
```

This contract appears among the confirmed patterns in Samples Validation, a reference file in the virtual-agent skill of the Zoom plugin, which is a partner-built Claude plugin in the anthropics/knowledge-work-plugins repository.